**A conversation about parallelizing a Claude app eval**

Two engineers are looking at a Python eval runner that sends test cases through their Claude-powered app one at a time.

**Priya:** A full pass takes hours, so nobody reruns it after a prompt edit. I want to launch every case at once.

**Tomás:** Concurrency is right, because a pass that finishes in minutes is what makes iteration practical. Put a bound on in-flight requests, though. An `asyncio.Semaphore` sized near our account's rate limit does it:

```python
sem = asyncio.Semaphore(max_in_flight)  # set near the account's rate limit

async def bounded(case):
    async with sem:
        return await run_case(case)  # our own run-and-grade function
```

**Priya:** What if we still see a 429 or an overloaded error? Today we just loop and try again straight away.

**Tomás:** That loop multiplies cost where we can't see it, and one transient 429 can bring the batch down. We need backoff with jitter, a cap on attempts, and the retry count saved with each attempt. Then attempts run versus attempts scored is visible in our data.

**Priya:** A stuck stream could hold a semaphore slot. Our inactivity timeout should release it.

**Tomás:** It won't reliably, since a hung connection can send keepalives indefinitely. A hard limit on total time per case reclaims the slot and halts retries. It can't abort the request, which may continue in the background.

**Priya:** Is anything else missing, given that we already write rows incrementally and resume idempotently?

**Tomás:** A trustworthy runner has four more properties. We've covered the wall-clock ceiling and the jittered backoff with visible retries. The other two are explicit case-retry semantics and a failure class on every failed attempt. Adding them now is cheap, and finding them absent mid-run is expensive.